**HubSpot engagements in the CRM API**

Engagements is HubSpot's term for calls, emails, meetings, notes and tasks. According to the HubSpot CRM API endpoint reference in the `hubspot` plugin of the GitHub repository anthropics/claude-tag-plugins, all five are CRM objects. They are therefore handled through the generic v3 object endpoints, the same ones used for contacts, companies and deals, with the engagement's type name in the path.

```
GET  /crm/v3/objects/calls
POST /crm/v3/objects/notes
GET  /crm/v3/objects/notes/{id}
```